**Our company has a parent and a sister company. When the k12-teacher-skills CLA says "You," which of us does it mean?**

In the Individual Contributor License Agreement (CLA) v2.2 for Anthropic's k12-teacher-skills project, "You" (or "Your") means the copyright owner, or a legal entity authorized by the copyright owner, that is making the agreement with Anthropic, PBC. For legal entities, the definition groups related organizations together. The entity making a Contribution and all other entities that control it, are controlled by it, or are under common control with it are considered a single Contributor. If the parent controls your company, and the sister company is under common control with yours, all three count as one Contributor.